The Python script header in Task 4 (Chart Generation) of the initiating-coverage skill, in the `anthropics/financial-services` repository, fixes the global look of the charts. It applies matplotlib's `seaborn-v0_8-darkgrid` style and seaborn's `husl` color palette, then defines constants for resolution (300 dots per inch), figure size (10 by 6) and three font sizes. Here `plt` is matplotlib.pyplot and `sns` is seaborn.

```python
plt.style.use('seaborn-v0_8-darkgrid')
sns.set_palette("husl")

DPI = 300
FIGURE_WIDTH = 10
FIGURE_HEIGHT = 6
TITLE_FONT_SIZE = 14
AXIS_FONT_SIZE = 12
LABEL_FONT_SIZE = 10
```